**Q: I'm on the Data retention page in the Claude Console after registering our Google Cloud bucket by API. What do I click?**

First select **Organization** at the top of the page, and confirm that you're in the Anthropic organization that registered the bucket. Then click **Finish setup** beside that bucket. This is how Admin API users of customer-owned storage in Enterprise Frontier Safeguards (beta) get the Terraform file that creates the bucket.

In the dialog, select **Terraform** and enter your Google Cloud project's ID. Download `customer-bucket-setup-gcs.tf` into an empty folder. The dialog also displays the two `terraform` commands, already filled in with your own values, for you to run in that folder.